**Traffic classes in a preserved-thinking migration**

A traffic class is a distinct way an application sends conversations to Claude, such as an interactive chat path or a background agent loop. In a preserved-thinking migration, which removes history edits that invalidate `thinking` blocks on models like Claude Fable 5.2, each class counts as its own harness, even when the classes share one API key. Profiling where conversations break, applying fixes and validating those fixes are all done separately for each class.